Up to 30 days is how long Anthropic retains container data when a Claude API request runs code in a persistent container. The feature with this retention period is the code execution tool, which a Messages API call to `/v1/messages` uses through `code_execution`. HIPAA readiness does not cover that tool, and neither form of zero data retention does: it falls outside Legacy ZDR and outside EFS ZDR (Enterprise Frontier Safeguards, in beta).